**The Conventional Path to Faster Code**

Anthropic's article "Optimize code performance quickly," published on claude.com on October 6, 2025 under the product Claude Code, argues for a move from reactive profiling to proactive optimization. Its aim is to have developers use Claude.ai and Claude Code to find and fix bottlenecks before production slows down. To make that case, it first describes four conventional practices.

*Profiling.* Work typically begins only after users complain or a monitoring alert fires. Developers open a profiler, a tool that shows where an application spends its time. The article names Chrome DevTools, New Relic and Datadog as examples. Developers study flame graphs, locate CPU hotspots and relate slow functions to business logic.

*Manual algorithm review.* Engineers then read the code for nested loops, inefficient data structures and redundant operations. They calculate time complexity and swap brute-force solutions for optimized ones. The article says that this takes deep knowledge of the codebase, and that critical bottlenecks can escape a first review when the code runs to hundreds of thousands of lines.

*Load testing and benchmarking.* Teams simulate traffic to set a performance baseline, make improvements, and measure how throughput and latency change under simulated production load. Accuracy depends on sophisticated environment setup and realistic data generation, and the article says that the cycle stretches projects over multiple sprints.

*Incremental refactoring.* Inefficient code is replaced piece by piece through optimized database queries, caching and refactored algorithms. In the article's assessment, this keeps deployment risk to a minimum, at the cost of extensive testing and coordination among multiple engineers.